An internal IT helpdesk agent built on Claude draws on one enormous knowledge file. VPN settings appear in four places, and the agent still misses them in eval runs. The developer's instinct is to write a fifth, clearer explanation.

The hill-climbing guide in the `claude-api` skill, which covers improving a Claude app against a fixed eval, classes this as a structural failure: the content is present, but the model is not reaching it. Adding more of the unreached content does not address that. The fix is to reorganize the artifact being tuned, and three moves are named:

- Consolidate duplicated facts into one table.
- Split a monolith file.
- Fix the routing.

For the helpdesk agent, that could mean merging the four VPN passages into a single table, breaking up the large file, and correcting how the agent is directed to the right piece.